One developer at a cheese importer looks after two deployments that connect Claude to order data, one on Kubernetes and one on a single Docker machine, and asks whether the old signing certificate is erased the same way on both. It isn't. For a Claude Enterprise MCP tunnel whose certificate authority (CA) setup created, Helm nulls four keys of the `mcp-tunnel` Secret:

```bash
kubectl -n mcp-tunnel patch secret mcp-tunnel \
  -p '{"data":{"ca.crt":null,"ca.key":null,"ca-pending.crt":null,"ca-pending.key":null}}'
```

Docker Compose removes two files, from the deployment directory on the first host:

```bash
sudo rm data/ca.crt data/ca.key
```

Neither deletion can be undone, and nothing can renew the server certificate until setup passes. Delete only once the tunnel has room for a new CA under its limit of two, and run setup immediately afterward.